A developer who wants oversight of an AI coding task can step in early, midway or late. Stepping in early means approving a plan before any work begins, midway means looking over every edit at the moment it is proposed, and late means reading the finished changes. All three are available when working with Claude in the Claude Code extension for VS Code. If edits turn out to be unwanted, the extension's way back is rewinding the files to an earlier message.